Thinking block clearing lets a developer replace the retention rule that a Claude model applies to earlier thinking blocks, the blocks of reasoning sent back in a conversation. It works in either direction. A model that keeps thinking from all earlier turns by default, such as Claude Opus 4.8, can be moved away from that default, and so can a model that keeps only the turn in progress, such as Claude Haiku 4.5. Progress updates fall within the scope of clearing as well.